Precise relevance judgments depend on rich input, so the Claude Cookbook's contextual retrieval guide for RAG (September 13, 2024) does not score bare chunks in its second retrieval stage. Each candidate is passed along as its original text, a blank line, the label `Context:` and the chunk's generated description. In the Python code these parts come from the metadata fields `original_content` and `contextualized_content`, and the combined strings go to the reranking model, Cohere's `rerank-english-v3.0`.

```python
f"{res['metadata']['original_content']}\n\nContext: {res['metadata']['contextualized_content']}"
```